**Which model and effort level for PDF forms in Claude? And where's the setting?**

Start with your default model, whether you're creating a new interactive PDF form or converting a static one. From there, adjust the effort level to suit the form:

- **Simple forms:** lower the effort level to get faster answers.
- **Complex layouts or unique design elements:** raise the effort level, which gives Claude more time to think through the file.

You change the effort level in the model menu, which sits next to the send button. If the model you've selected has a thinking toggle, turning it on is another optional way to give Claude more time to produce a high-quality file.